**Bulk API 2.0 ingest jobs in Salesforce**

An ingest job loads CSV data into Salesforce asynchronously. The API reference in the `salesforce-api` skill of Anthropic's claude-tag-plugins repository gives its endpoints in order:

```
POST  /jobs/ingest
      {object, operation:"insert"|"update"|"upsert"|"delete"|"hardDelete", externalIdFieldName?, contentType:"CSV", lineEnding}
PUT   /jobs/ingest/{jobId}/batches             Content-Type: text/csv
PATCH /jobs/ingest/{jobId}                     {state:"UploadComplete"} or {state:"Aborted"}
GET   /jobs/ingest/{jobId}
GET   /jobs/ingest/{jobId}/successfulResults
```

Setting `UploadComplete` starts processing, while `Aborted` cancels the job. Polling reports `JobComplete`, `Failed` or `InProgress`. Processed rows come back as CSV, and `/failedResults` and `/unprocessedrecords` are also available.